**Reference table: the ten onboarding groups in Claude for Manufacturing**

The `onboarding` skill of the Claude for Manufacturing plugin gathers a plant's configuration in ten groups. The table lists them in running order, which was chosen so that reading comes early and the user faces fewer questions.

| # | Group | How it is mostly handled |
|---|---|---|
| 1 | Systems | Asked by category, then supported connectors tested |
| 2 | Documents | Collected in bulk, classified, mined |
| 3 | Export folder and dropped files | Read, then confirmed one at a time |
| 4 | Time configuration | Asked, then tested |
| 5 | Vocabulary and report depth | Short questions, or confirmed from documents |
| 6 | Sites | Short questions |
| 7 | Capability profile and machining data | Medium-length questions |
| 8 | Standards, clauses and approved suppliers | Collected as documents |
| 9 | Templates | Collected as files |
| 10 | Commercial rates | Asked and shown once |

**Numbering and files.** Each group number equals the step number in the skill's `SKILL.md`. Three topics have files of their own: `document-intake.md` covers the group 2 document drop, `time-config.md` covers group 4, and `connector-options.md` covers the connector options at Step 12.

**Group 6.** Sites does not come last, because groups 4, 5 and 7 are site-scoped, meaning that their values can differ from one plant to another. The skill instructs Claude to find out whether more than one plant exists before it records anything that varies by plant.

**Group 10.** Claude is to ask for the commercial rates and display them a single time for a yes. They are then saved as confirmed in the plant profile, unless they are set in the environment.